“This account is already linked somewhere else” is a message from Claude Platform's Verification Portal that a retry won't clear, because a cloud account can hold a link in just one place at a time. Start by finding out whether a different organization of yours has the link. To have the account moved, contact your account team or Anthropic support.